**Troubleshooting `AGENTS.md` in Claude Code: symptoms and causes**

These entries concern the agents-md mod, the built-in Claude Code plugin that loads `AGENTS.md`, in its modes `claude-md-or-agents-md` (the default) and `claude-md-and-agents-md`. Each cause is a documented difference from the way the engine handles `CLAUDE.md`.

**Symptom: a subdirectory's `AGENTS.md` was not restored after a compaction.**
The plugin attaches such a nested file without registering it in the loop's read-file state, so the engine does not bring it back among the recently read files. It returns when the next `Read` under that directory makes the plugin attach it again.

**Symptom: an edit to a nested `AGENTS.md` during the session drew no announcement.**
The cause is the same missing registration: a mid-session change to a file that the plugin attached is not re-announced.

**Symptom: results differ when the working directory is named through a symlink.**
The mod compares paths as they are spelled. The engine, by contrast, resolves a symlinked alias of the working directory before it decides whether a file lies inside.

**Symptom: an `@` import in `AGENTS.md` is missing, and no dialog appeared.**
Check whether the import points outside the working directory. Such an import depends on the approval that the engine asks for a `CLAUDE.md`'s external imports. Once that approval has been given, the import is honoured; without it, the import is left out, which is also what happens to a `CLAUDE.md`'s. No dialog appeared because only `CLAUDE.md` imports raise it.